**Q: Getting HTTP 400 with error code -32020 from an MCP server. Meaning?**

Code `-32020` is `HEADER_MISMATCH` in Model Context Protocol (MCP) version 2026-07-28, and the response that carries it is called `HeaderMismatchError`. The server rejected your request for one of two reasons: values in the HTTP headers don't match the corresponding values in the request body, or required headers are missing or malformed.

The status you saw is the expected one, because for HTTP the response status code for this error MUST be `400 Bad Request`. To fix it, confirm that the required headers are present and well formed, then compare each header value with its counterpart in the JSON body. A typical message names the culprit, for example "Header mismatch: Mcp-Name header value 'foo' does not match body value 'bar'".